**Dangerous `rm` commands that still stop when Claude Code skips permissions**

Even with nearly all prompts skipped, removing a critical path like `~` gets special handling in Claude Code. The Desktop app and the VS Code extension's chat panel refuse it by default, and a `PermissionRequest` hook that allows it is the exception. The terminal asks you first. If that request comes from an in-process teammate or a background-started subagent, it has no countdown timer. These are the defaults of `bypassPermissions` mode, which is meant only for isolated containers and VMs.